**`listen.trusted_proxies` (Claude apps gateway)**

`trusted_proxies` is an optional field in the `listen` block of `gateway.yaml` that takes CIDRs or IPs of frontends to trust. When it is set, the Claude apps gateway trusts `X-Forwarded-For` only from those peers and records the real client IP for per-IP rate limiting and audit. List no address or range that developers connect from. List a frontend only if the last `X-Forwarded-For` entry it passes on is one no developer wrote. A frontend that appends the address of each connection qualifies; one that passes the header on as developers send it doesn't.